The best-selling item at a small ceramics studio this quarter is a speckled mug, and the potter's first instinct is to build the next campaign around it. Only a few remain in the storeroom.

The content-strategy skill in Anthropic's Small Business plugin is written to catch this. It tells Claude to cross-check stock before anything goes on the push list, the part of the sales brief naming products to promote. The stock figure comes from Shopify's inventory on hand. The skill explains the rule with an illustrative case: a brief that recommends pushing a product with eleven units left creates a campaign that sells out in two days and disappoints everyone it reached. It says the inventory check "matters more than it looks." Strong sales alone do not qualify the mug for promotion if it is about to stock out.